**DownloadFile and its `/content` suffix**

DownloadFile is the Claude Files API operation that returns what is inside a file. Its path is the file's own path with `/content` appended:

```http
GET /v1/files/{file_id}/content
x-api-key: <key>
anthropic-version: 2026-10-21
```

The suffix matters because dropping it selects a different operation. `GET /v1/files/{file_id}` is GetFile, whose response is the file's metadata rather than its contents. Neither request needs a beta header, since the Files API is out of beta.